"Claude Code in action" is a course on Claude Academy about working with Claude Code. Its lessons are grouped into four teaching sections, which appear in this order: "Steer the work", "Configure Claude", "Automate repeat work" and "Verify and share". After those four sections, the course closes with a quiz. The course is found under Courses in Claude Academy.